**Is `created_at` the moment the attestation changed?**

*I'm building a timeline from Compliance API Activity Feed events and assuming `created_at` on `org_security_control_attestation_updated` is always exactly when the change happened. Safe?*

Only for changes made by people. This activity type records changes to attestations on the Security posture page, and its timestamp has two meanings. If a person recorded, changed, re-saved, or cleared the attestation, `created_at` is the time of that change. If the change was automatic, `created_at` is the time the change was recorded, and that can be later than the change itself. The `actor` tells you which case you have: `user_actor` means a person, and `system_actor` means automatic, as with a `lapsed` action. On your timeline, label system events as "recorded at" rather than "happened at."